**Q: I just reconnected a connector while a cloud thread in my Claude project was already going, and the thread still acts like it isn't there. Do I have to start over with a fresh thread?**

You don't need a new thread. Send the existing one a message. A cloud thread, meaning a cloud session that Claude runs for a task in the project, picks up a connector you add or reconnect after the next message you send it.

The same holds for a brand-new connector added at claude.ai/customize/connectors. Connectors are the MCP servers on your claude.ai account, and they supply a cloud thread's MCP tools. This describes Projects, in public beta on Pro, Max, Ultra, Team, and Enterprise plans.